**Can Claude Code tell me who wrote a web page and when? What about YouTube links?**

*I paste links while researching and want to know how old the material is. I assumed fetching only returned the body text.*

WebFetch, the Claude Code tool that retrieves web pages, gained that information in version 2.1.359 on January 5, 2027. For a web page, the release added the page's authors and dates to what WebFetch includes. For a YouTube video, it added four items: the channel, the date, the length and the description. On that version you can give Claude a link and ask about authorship or age along with the content.